The New version of the `@Claude` Slack app, Claude Tag, starts with no access of its own. GitHub repositories and other connections from individual users' linked claude.ai accounts do not carry over to it. Until an admin adds connections, and configures GitHub access for code work specifically, a code request in a channel that has switched to New has nothing to clone.